OpenTelemetry is vendor-neutral, and most observability platforms support it, which is why traces from the Claude API and the Anthropic SDK can be viewed in a platform that a team already runs. Both the API and the SDK use attributes from the GenAI semantic conventions on their spans, the individual steps in a trace. A platform that supports those conventions can recognize the spans without extra setup. That recognition is conditional on the platform supporting the conventions.